**Q: What is the "capability profile" in Claude for Manufacturing for, and what do I lose by deferring it?**

It is part of group 7 of the plugin's onboarding interview, and it feeds the manufacturability check and bid/no-bid recommendation in the `customer-inquiry-intake` skill. It captures materials routinely run and any explicitly not run, processes done in-house versus sent outside, the size envelope (the largest thing that fits the machines), the tightest tolerance by process, and certifications held, with expiry dates where relevant. Claude is told to ask for demonstrated tolerance, not aspirational, because that number is the basis for declining work. If the group is missing, bid/no-bid degrades to a constraint-free recommendation and must say so.